**EFS cloud resources at a glance**

Setting up Enterprise Frontier Safeguards (EFS, in beta) on Claude Platform involves two kinds of cloud resource, and only one of them is mandatory. The storage bucket must be your own. The encryption key can be your own too, but any workspace without one falls back to an Anthropic-managed key. Both resources are added in the Claude Console on the Data retention page, after you choose **Organization** at the top of that page.